**`permission_policy` on a Managed Agents custom tool**

`permission_policy` is optional on a custom tool (`type: "custom"`) in the agent object returned by the Claude API's Create Agent endpoint (`POST /v1/agents`, beta header `managed-agents-2026-04-01`). It can be absent from the response when no policy was set, and an absent policy means `always_allow`. When present, it is a `BetaManagedAgentsAlwaysAllowPolicy`, a `BetaManagedAgentsAlwaysAskPolicy` or a `BetaManagedAgentsAutoPolicy`.